# Pre-launch checklist: a long-running assistant on the beta Claude Messages API

Review these body parameters of `POST /v1/messages` before releasing an assistant whose sessions run long.

- [ ] **Compaction threshold chosen.** The `compact_20260112` entry in `context_management.edits` compacts older context automatically when its threshold is reached. Without a `trigger`, that happens at 150000 input tokens; supply an `input_tokens` trigger to change it.
- [ ] **Summary guidance written.** The edit's optional `instructions` string adds instructions for summarization.
- [ ] **Pause behavior decided.** The optional boolean `pause_after_compaction` controls whether to pause after compaction and return the compaction block to the user.
- [ ] **Cache misses explainable.** Put `previous_message_id` in the optional `diagnostics` parameter, then read `diagnostics.cache_miss_reason` in the response for an explanation of any prompt-cache divergence from that earlier request.
- [ ] **Declines handled.** The value `"default"` for `fallbacks` asks for the requested model's server-defined default fallback configuration. If the model doesn't support fallbacks, the request runs on it alone and a declined request stays declined, so the client still needs a path for refusals.
- [ ] **Task budget checked for listed fallback models.** If you list `fallbacks` entries instead and send the `server-side-fallback-2026-07-01` beta header, an entry that omits `output_config.task_budget` (token budget tracking across contexts) inherits the request's budget only when the fallback model accepts one of that size. The attempt has no task budget when the request sets none, the model doesn't accept it, or the entry sets `task_budget` to `null`.

```json
{
  "context_management": {
    "edits": [
      {
        "type": "compact_20260112",
        "instructions": "Keep decisions and deadlines.",
        "pause_after_compaction": false
      }
    ]
  },
  "diagnostics": {"previous_message_id": "<previous-message-id>"},
  "fallbacks": "default"
}
```